When a virtual camera in a Zoom meeting wants to know what resolution and frame rate suit the network, it can read the suggestion the Zoom Meeting SDK provides. The suggestion arrives as a `VideoSourceCapability` named `suggest_cap`, whose `width` and `height` give the resolution and whose `frame` gives frames per second. The Zoom plugin's Windows example reads it in `onPropertyChange`, a callback of `IZoomSDKVideoSource`.

```cpp
void onPropertyChange(IList<VideoSourceCapability>* support_cap_list,
                      VideoSourceCapability suggest_cap) override
```